**Q: I've built a few collections workflows, and getting the level of pressure right always seemed like the whole job. Why does Anthropic's invoice-chase skill care so much about sounding like the owner?**

Because, by the skill's own account, correct pressure alone doesn't save the owner any rewriting. The invoice-chase skill in Anthropic's Small Business plugin puts it this way: "A correctly firm reminder that doesn't sound like the owner still gets rewritten by hand, which is the outcome the skill exists to prevent." The skill treats firmness and voice as two separate things that both matter. Firmness is set by `tone-matching.md` from payment history, and the sound of the message is set by the plugin's shared voice profile.